**Did I miss an opt-in string?**

*My app already sends `managed-agents-2026-04-01` for sessions. Now that I'm registering a webhook endpoint in the Claude Console, do I have to add a second value next to it?*

You already have the one you need. Webhooks for Claude Managed Agents are in beta, and the beta header they require is `managed-agents-2026-04-01`. No additional webhook-specific header is listed. A beta header is what gives you access to experimental features and new model capabilities before they join the standard API.

The new item in your setup is the signing secret: a 32-byte value prefixed with `whsec_`, shown only once when you create the endpoint. Store it securely and set `ANTHROPIC_WEBHOOK_SIGNING_KEY` to it so you can verify deliveries.